**Where `output_file_too_large` comes from in the Claude API**

The code `output_file_too_large` is one of five values that a bash code execution error can report in a Claude Messages API response. The remaining four are `execution_time_exceeded`, `too_many_requests`, `unavailable`, and `invalid_tool_input`. Each is read from the `error_code` field of an object nested in a `bash_code_execution_tool_result` block, and that object's type is `bash_code_execution_tool_result_error`.